For a native mobile app with its own custom UI on top of Zoom Video SDK, two guides apply. A delegate-driven lifecycle is the trait attached to the iOS Video SDK, covered in `ios/SKILL.md`. Tokenized sessions are the trait attached to the Android Video SDK, covered in `android/SKILL.md`. This is how the Zoom plugin for Claude, in the anthropics/knowledge-work-plugins repository, characterizes them in its skill `build-zoom-video-sdk-app`.